**From one number to several: refining a Python client's timeout**

Twenty seconds is written as `timeout=20.0` in the Anthropic Python SDK, since a float is read as seconds. A service that wants connecting, writing and reading to have their own values needs a richer type than a float.

```python
import httpx2
from anthropic import Anthropic

simple_client = Anthropic(timeout=20.0)

granular_client = Anthropic(
    timeout=httpx2.Timeout(60.0, read=5.0, write=10.0, connect=2.0),
)
```

The second client sets `connect` to 2.0, `write` to 10.0 and `read` to 5.0. The type that holds those values is `httpx2.Timeout`, imported from the `httpx2` package.